A company selling a news-briefing product deploys into whichever cloud each customer already uses. Its engineer needs to know where Claude can read linked articles on its own, so that she can avoid shipping a separate downloader.

The web fetch tool, which retrieves webpages and PDFs for Claude, is stable on four platforms: the Claude API, Claude Platform on AWS, Claude Models on Google Cloud (Anthropic managed), and Microsoft Foundry. It is offered there both with and without dynamic filtering, the feature in which Claude runs code to trim fetched content before it enters context. One exception applies on Microsoft Foundry, where deployments hosted on Azure support only the basic `web_fetch_20250910` version.

Model choice can narrow the list. For Claude Mythos Preview, web fetch is available on the Claude API and Microsoft Foundry, so customers using that model with this tool belong on one of those two.